**Key terms for on-demand compaction on Google Cloud and Microsoft Foundry**

*Compaction request.* A request, separate from normal conversation turns, that sends the conversation as it stands together with this parameter:

```json
"compaction": {"type": "summarize"}
```

Claude returns a summary in place of a reply. The feature is called on-demand compaction because the application determines when to send this request.

*Compaction block.* The single `compaction` block in the response. It holds the summary as readable text plus a signature. In future requests it goes first in `messages`, exactly as it came, and the messages it summarizes are removed.

*Beta header.* The mechanism on Claude Platform for reaching an experimental feature or a new model capability before it becomes part of the standard API. On-demand compaction is a feature of that kind, so an application opts in to it with a header.

*`compact-2026-09-04`.* The value of the beta header that enables on-demand compaction. No other beta header is listed as required for the feature. It belongs on the compaction request, and it also belongs on every later request that carries the signed block.

*Beta status.* The status of on-demand compaction on Claude Models on Google Cloud, whether Anthropic managed or Google managed, and on Microsoft Foundry, whether hosted on Anthropic or hosted on Azure. The beta covers select models, and the list of models depends on the offering.

*Messages API.* The API listed as supporting on-demand compaction on those Google Cloud and Microsoft Foundry offerings. A developer on either cloud who wants Claude to summarize a conversation at a chosen moment adds the `compaction` parameter and the `compact-2026-09-04` header to a Messages API request for a supported model.